**`time_bucket_width` on Get Token Usage By Dimension**

`time_bucket_width` sets the time granularity of `GET /v1/organizations/analytics/usage`, the Claude API's beta token usage endpoint. It accepts `1d`, `1h` or `1m`. When it is set, the response has one row for each time bucket and `group_by[]` dimension combination that has usage, and the row's `starting_at` and `ending_at` are that bucket's bounds. The request must then include `ending_at`. The time bucket also counts toward `limit`, the number of rows per page.

```
GET /v1/organizations/analytics/usage?starting_at=2026-03-01T00:00:00Z&ending_at=2026-03-15T00:00:00Z&time_bucket_width=1d&group_by[]=product
```